**What order should I try fixes in for `431` errors?**

*A few people on our Claude apps gateway get `431` (headers too large) once they've signed in. My plan was to start cutting groups in our identity provider. Is that the right first move?*

It's the last move. Begin with the first of these steps that applies to your gateway:

1. If the gateway is older than v2.1.284, upgrade it. Those versions reject headers above 16 KiB rather than 256 KiB.
2. If `limits.max_request_header_bytes` is set, raise the value or remove the key.
3. If neither applies, or `431` continues afterward, have your identity provider emit fewer groups.

When you do trim groups, keep those that your gateway settings name, such as the ones in `oidc.allowed_groups`, which decides who can sign in.